**Approval decision delivered, Claude Opus 5.6 carries on as if it never came**

*After a batch of tool results, my app appends `{"role": "system", "content": "Option B approved."}`. No API error, but sometimes no reaction either. Ideas?*

Add an opening line that introduces the text. On Claude Opus 5.6, a mid-conversation system message placed after tool results in the Messages API might be ignored without one, for example when it holds a decision or a handoff note. Pick the line by origin:

- Text from your application: "This app received the following while you were working."
- The end user's words: "The user sent the following message while you were working."

If your application produced the approval, send:

```json
{
  "role": "system",
  "content": "This app received the following while you were working. Option B approved."
}
```